At the moment a tool call begins streaming from the Messages API, your code can already read the call's `id` and the tool's `name`, but the `input` is just `{}` because its contents have not been sent yet. These values sit in a `content_block` object of type `tool_use`, and the event that carries it is `content_block_start`. For a call with the ID `toolu_01` to a project lookup tool, the event is:

```json
{"type": "content_block_start", "index": 0, "content_block": {"type": "tool_use", "id": "toolu_01", "name": "lookup_project_status", "input": {}}}
```